Higher token use in the Claude tab of third-party (3P) Claude Desktop deployments was a consequence of a memory change in v20.24353.0, released on 2027-01-05. Once it has given its answer, Claude reviews the conversation a second time and saves things that the user brought up in passing. Organizations that prefer no memory in the Claude tab can list `mcp__memory` in the `disabledBuiltinTools` setting.